The `review-pr` command of the pr-review-toolkit plugin gives Claude an output template titled "PR Review Summary". Each finding names the agent that reported it and its file and line, and the template closes with an ordered action list:

```markdown
# PR Review Summary

## Critical Issues (X found)
- [agent-name]: Issue description [file:line]

## Important Issues (X found)
- [agent-name]: Issue description [file:line]

## Suggestions (X found)
- [agent-name]: Suggestion [file:line]

## Strengths
- What's well-done in this PR

## Recommended Action
1. Fix critical issues first
2. Address important issues
3. Consider suggestions
4. Re-run review after fixes
```